VillageSQL Skills is a plugin listed in the Claude marketplace, where its page slug is `vsql-extension-builder`. It provides skills for VillageSQL, which the listing describes as MySQL with extensions. The plugin serves two main jobs. One is building VillageSQL extensions end-to-end, which includes porting existing PostgreSQL extensions to MySQL. The other is installing VillageSQL Server.